"Handles the member" is the entire description of a function named `process` in a car-wash chain's Claude agent. In reality it ends a monthly plan and deactivates the windshield tag. The developer is about to let the platform evaluate calls to it automatically.

That setting is the `auto` permission policy for custom tools in Claude Managed Agents, custom tools being functions that your application runs. `auto` relies on the tool's name and description, so the definition needs to say what the tool changes. A vague label hides the effects that matter. A better definition:

```json
{
  "type": "custom",
  "name": "end_membership",
  "description": "Ends a monthly wash plan and deactivates the member's windshield tag.",
  "input_schema": {
    "type": "object",
    "properties": { "member_id": { "type": "string" } },
    "required": ["member_id"]
  },
  "permission_policy": { "type": "auto" }
}
```

If the cancellation can't be undone, `always_ask` is the recommended policy instead.